A regional customer success leader at Asana who wants to know which leading indicators drove an account's churn forecast can ask right where the morning renewals digest appears. Because that space is shared, the leader can also coach the agent behind it to retain something for the following run, so the report improves each morning. The Chief Customer Officer and Chief Revenue Officer receive the same automatic delivery, prepared globally first and then by region. As Anthropic reported on September 29, 2026, the AI agent producing it is called At-Risk Renewal.